An operations coordinator at an events company notices that her team's AI tools sit idle until somebody remembers to ask them something. She asks whether any company has automation that starts by itself when a task moves forward.

Anthropic's case study of the media agency Brainlabs reports such a setup. Brainlabs runs Managed Agents inside Notion, the workspace holding its knowledge base and team workflows, and the setup triggers Claude when work changes state. With that in place, the case study says, Brainlabs was seeing what proactive, not just reactive, automation looks like inside a working agency.

CTO Ben Vincent explained the mechanism: "We use actions. We get them to look at the Notion boards, and when something is happening it fires off to Claude." In one example, a Notion agent tags a sufficiently complex task with "Claude", and a managed agent called Get Stuff Done picks it up.